# Troubleshooting Claude for Financial Services: Files, Formulas and Slides

Claude for Financial Services has three known limitations. Each entry below matches a symptom to the limitation behind it.

## A data room review will not fit

**Cause:** large files or numerous documents may exceed Claude's input limit. Claude can handle several documents in one request and can process hundreds of documents from a data room (the set of files shared for due diligence), but the limit still applies.

**Response:** reduce what you submit at once. Claude can create data extraction templates and organize findings for review, which helps structure the extraction of commercial terms, financial metrics and risk factors and the search for material issues.

## A formula in an Excel model looks wrong

**Cause:** models that Claude builds in Excel, including DCF (discounted cash flow), LBO (leveraged buyout) and comparables analyses, may require manual review and adjustment where the formulas are complex.

**Response:** review and adjust the complex formulas by hand. Claude can support the check: it analyzes existing workbooks, including complex ones, and reviews existing models to help identify formula errors. It can also create a simple, well-structured model to validate the assumptions of a more complex one.

## A deck does not match the firm's template

**Cause:** PowerPoint creation has limited support for complex templates and formatting.

**Response:** check the template and formatting yourself when they are elaborate. Keep this limitation in mind both when Claude creates a slide deck for an investment committee or board and when it converts a PDF or Word document into a PowerPoint file.